**`"include"` credentials and large files in Claude connectors**

`credentials: "include"` makes Claude transfer a file with the tool call's `Authorization` header, and it has two limits for large files. A large upload can reach the MCP server 20 minutes after the tool call, still carrying that call's token, so `"omit"` is the choice if the server can refuse the token by then. For a large download, `"include"` means Claude gets the whole file in one `GET` and doesn't resume it, so use `"omit"` there. With `"omit"`, the URL carries its own authorization. Both values belong to file targets in the experimental `io.modelcontextprotocol/files` extension.